"Not allowed by your organization" shows up during a Claude Desktop zip file import in Claude for Government when your organization doesn't allow a particular kind of data. If you need that data, ask your administrator to allow it. After that, restart Claude Desktop, import the same zip file again, and click **Import as my own** when the app asks whether the file is your own export.